A data analyst for a furniture retailer feeds product descriptions to Claude Opus 5.5 and loads the results into a table with fixed columns. A reply with a missing field or an odd shape breaks the import. An older tutorial told her to start Claude's reply for it with an opening brace, and she wonders whether that is the right fix.

On a current model it isn't. Starting the reply that way is assistant-message prefill, and Claude Opus 5.5 returns a 400 for any request ending with an assistant message, as do Claude Sonnet 5.5, Claude Fable 5.1 and Claude Haiku 5.5. Only the legacy Claude Haiku 4.5 accepts it.

What she needs is structured outputs. In the API request she sets `output_config.format` and supplies a JSON schema describing her fields. The output is then guaranteed to match that schema.